The advisor in Claude Managed Agents (beta) is a model that a session's primary thread consults mid-turn for strategic guidance, and it is a different kind of thing from a subagent. It doesn't appear in the results of the agent's `list_agents` tool. The `send_to_agent` tool, which an agent uses to send a follow-up message to a subagent, has no way to reach it. Access to the advisor is limited to the primary thread of the session, so subagents can't consult it.